**Three executors whose lists differ by a single model**

One entry separates the advisor lists of three executors (top-level request models) in the Claude API's beta advisor tool. All three may consult Claude Haiku 5.5; Claude Sonnet 5, 5.5 and 5.6; Claude Opus 4.7, 4.8, 5, 5.5 and 5.6; and Claude Fable and Claude Mythos 5, 5.1 and 5.2. That makes 15 advisors, which is the entire list for `claude-haiku-5-5` and `claude-sonnet-5`. The third executor gains a sixteenth option by being allowed to advise itself, and that model is `claude-opus-4-6`.